Anthropic's buying agent, a Claude-powered chat assistant for people who want to buy Claude for their company, hands larger or more complex deals to a human sales rep together with the full conversation details. Carl Johnson, a sales development leader at Anthropic, described the effect in his September 30, 2026 article: "A rep starts the conversation already knowing what the customer needs, what they've been told, and how we can best help them." The agent runs on Claude Managed Agents (beta).